**Q: Am I remembering correctly that sessions in Anthropic's beta API can be either deleted or archived, with separate endpoints?**

That's correct. Anthropic's beta API reference lists Delete Session and Archive Session as two endpoints, alongside four others for creating, listing, getting and updating sessions:

```
POST   /anthropic/v1/sessions                        Create Session
GET    /anthropic/v1/sessions                        List Sessions
GET    /anthropic/v1/sessions/{session_id}           Get Session
POST   /anthropic/v1/sessions/{session_id}           Update Session
DELETE /anthropic/v1/sessions/{session_id}           Delete Session
POST   /anthropic/v1/sessions/{session_id}/archive   Archive Session
```

Get, Update and Delete Session all use `/anthropic/v1/sessions/{session_id}` and are told apart by the methods `GET`, `POST` and `DELETE`. Archive Session is a `POST` to the `/archive` subpath of the session.